**Letting Claude walk you through the Sentry setup**

To offer your Sentry organizations and projects as choices, and later to look up the short ID of the demo issue, Claude needs an authenticated Sentry MCP connection during setup. Sentry's Agent Plugin for Claude Code provides it. One script installs or updates that plugin at project scope, with the record kept in `.claude/settings.json`, and opens Claude on the `CLAUDE.md` walkthrough. That script is `./start.sh`, run after `cd managed-agents/sentry-autofix`, and it is the guided entry point to the sentry-autofix quickstart for Claude Managed Agents.